**Anchored versus unanchored patterns on late tool output**

A prefix on each line can defeat a pattern tied to the beginning of a line, and multi-line patterns can fail too:

```python
import re

anchored = re.compile(r"^Q2 revenue", re.MULTILINE)  # can miss prefixed lines
inside_line = re.compile(r"Q2 revenue")              # safer
```

The API can add such prefixes, or a header in a result, to the transcript a Claude Enterprise organization's Inference hooks server receives. Line prefixes go on late output from async tools, where both the application's immediate answer and the later output arrive as `tool_result` blocks.